`last_checked_at` records when the latest check of a customer-owned Amazon S3 bucket ran, and its companion field `healthy` records whether the bucket passed. The Admin API includes both in `status` for Enterprise Frontier Safeguards (beta) buckets whose lifecycle value, `status.type`, is `available`, `active`, or `draining`. The Claude Console shows `healthy` set to `false` as **Failed last check** for `available` and `active` buckets.